**I've just inherited our Claude apps gateway deployment and I'm stuck. Who can I ask for help?**

There are three channels for questions, feedback, and problems with Claude apps gateway. You can use Claude Code support at `https://support.claude.com/en/collections/14445694-claude-code`. You can open an issue on the Claude Code GitHub repository at `https://github.com/anthropics/claude-code/issues`. Your organization's Anthropic account team is the third option. Before posting to a public issue, review and redact what you attach. The gateway's stderr includes the audit event stream, the audit log records developer identities, and a developer's debug file records hook and MCP server output from their machine.